**Changing the provider review setting without losing gateway settings**

Claude Desktop ignores LLM gateway settings entered in its in-app configuration window once a managed configuration takes effect, and deploying the server-side Auto mode checks key in a profile that has no gateway settings would trigger exactly that. The key should go where the gateway settings already live. That place is the existing gateway profile when a managed profile leaves `bootstrapUrl` unset, or the server's response when you host a bootstrap server that isn't a Claude apps gateway. In both cases you give `inferenceGatewayAutoModeServerChecks` the value `false` or `true`.